**Q: My understanding is that if I want an actual Zoom meeting to show up inside my page layout, with my own styling around it, Meeting SDK Component View is the one to pick. Have I got that right?**

Yes, that matches the "Custom Meeting UI (Web)" guide in the partner-built Zoom plugin in anthropics/knowledge-work-plugins. The guide says to use Zoom Meeting SDK Component View when four things apply. The app must join a real Zoom meeting. The meeting should render inside your page layout. You need custom placement and styling around the Zoom meeting UI. Finally, you still want Zoom meeting semantics, such as real meeting join and start behavior. Your description covers the first three directly, so the remaining check is whether you also want that join/start behavior.